Publishing a new version of an existing skill on Claude Models on Google Cloud (Anthropic managed) means calling `POST /v1/skills/{skill_id}/versions`, and holding `skills.create` is not enough for that call. Retiring a version with `DELETE /v1/skills/{skill_id}/versions/{version}` is likewise out of reach for a caller whose only skill permission is `skills.delete`. Google Cloud IAM checks a different permission for both version changes, namely `skills.update`.